A corrected tunnel domain or ID can leave behind tokens, a certificate authority (CA) entry and temporary settings. Claude Enterprise MCP tunnels clear them in a fixed sequence that starts with the correct tunnel's setup tokens. A CA fingerprint comparison comes next, ahead of any revocation on the wrong tunnel. Removal of a replaced Helm connect token Secret follows, and Argo CD settings are put back last. This closing stage is called revoking the unused credentials. Research preview tunnels need release 3.0.0 or later to follow it.